Elena manages reporting for a retail chain and would like a graph of how often Claude's cell changes collide in Excel, plus a tally of edits in Word. Her colleague has searched the traces for an afternoon and now plans to reconfigure the pipeline.

Reconfiguring will not help. With a custom OpenTelemetry collector for Claude for M365, available to Claude Enterprise organizations and to direct-provider deployments on Amazon Bedrock, Google Cloud Vertex AI, Microsoft Foundry or an LLM gateway, only one of the add-in's counters appears: `office_agent.token.usage`, a token-count event on completed `agent.stream` spans. The other counters, such as the Excel cell-edit collision count and the Word document-edit counts, are not sent to custom collectors and do not appear on spans.

For what Claude did to a document, Elena can use `agent.tool_execution` spans, the primary record of that, starting with `tool_name` and `tool.success`.